**Checking the branch and pull request when Claude Code won't follow up**

Two conditions in your checkout can explain why Claude doesn't begin working on a pull request. One is that the session is on a different branch from the pull request's own, which you fix by checking the right one out. The other applies to GitHub, where the branch may have no pull request yet. In both situations Claude Code starts no watch, its term for Claude's continuing work on a pull request. The GitHub case arises because opening a pull request isn't something `/steward` does.